Managing loan officers in nCino Mortgage from Claude involves tools named for each step: `ncino_mortgage_create_loan_officer` for creating, `ncino_mortgage_get_loan_officer` for getting, `ncino_mortgage_change_loan_officer_org` for changing the org, `ncino_mortgage_demote_loan_officer` for demoting, and the pair `ncino_mortgage_disable_loan_officer` and `ncino_mortgage_enable_loan_officer`. Each name starts with `ncino_mortgage_`, a prefix shared by every tool shown in the Claude marketplace listing for the plugin nCino Mortgage Admin MCP.